Handling incoming feedback without a person present requires finding new reports, knowing when the work is done, coordinating the fixes, and avoiding permission pauses. The Claude Code team matched a feature to each need in its June 30, 2026 article. A `/schedule` routine checks for reports, `/goal` and skills define done and how to verify it, dynamic workflows orchestrate agents for triage, fixing and review, and auto mode removes stops for permission. Both `/schedule` and dynamic workflows were research previews at that date. Together the four formed the team's example of a proactive loop.